# Legacy Systems and Security: How Anthropic Positions Claude for Government Codebases

Anthropic presents two uses of Claude for the code that governments run. One modernizes it and the other secures it.

**The maintenance problem.** According to Anthropic, most government IT spending goes toward keeping old systems running. The company says that Claude can read legacy codebases, document them, and rewrite them in modern languages. The intended results are that stalled modernization moves again and that budgets shift from maintenance to new outcomes.

**Modernization with Claude Code.** Anthropic's example is a COBOL backlog. Claude Code reads the legacy system, documents logic that was never recorded, writes tests, and moves modules to modern languages. The agency's engineers keep two responsibilities: they set the architecture, and they sign off on every merge. Anthropic says this use is best for agencies running decades-old benefit, tax, and case systems.

**Finding vulnerabilities.** The second use is built for government cybersecurity teams, and its aim is to find exploitable flaws before an attacker does. Claude scans mission codebases, ranks its findings by how risky they are, and proposes fixes. The security team approves every patch.

**A claim about Alberta.** Anthropic's Claude for government page carries an unnamed testimonial about Alberta's government. It says that Albertans trust their government with sensitive information, and it continues: "By using AI to find and fix vulnerabilities across our systems, we accomplished in hours what would have taken years." The comparison of hours with years is the speaker's own claim.